**I was about to write a background task that renews our short-lived tokens and rebuilds the Claude client each time. Does the Rust SDK handle any of that?**

It handles the caching and the renewal. In the Anthropic Rust SDK (beta), the client builder has a `credentials()` method that takes an async function. Your function has a single job: fetch an access token. The client stores the token it receives and gets a fresh one in two situations, before the current token expires and after a 401 response. This is how you send your own access tokens, for example to a gateway that sits behind your company's sign-in. Start from `ClientBuilder::from_env()`, set the gateway with `.base_url("https://gateway.example.com")`, chain `.credentials(...)`, and call `.build()?`.